**I just installed Anthropic's Engineering plugin and I'm a bit lost. What do I actually say to get its doc-writing help going?**

Ask in ordinary words. The `documentation` skill in the Engineering plugin (from Anthropic's knowledge-work-plugins repository) lists five trigger phrases in its description: "write docs for", "document this", "create a README", "write a runbook" and "onboarding guide". Those exact phrases aren't the only way in. The description also says the skill applies when the user needs help with any form of technical writing, and it names API docs, architecture docs and operational runbooks as examples. A request such as "write a runbook for restarting our queue workers" matches one of the listed phrases directly.